`529` responses to write requests have two likely explanations in self-hosted Claude Managed Agents on Docker Compose: Docker's disk is full, or the server is under load. Check the disk right away, for example with `df -h` on Linux. If it has room, retry the request. The check is urgent because session volumes share the disk with the database. PostgreSQL can stop within minutes on a full disk, and from then on reads fail as well as writes.